A TypeScript developer at a landscaping company is writing a rain-forecast function for an agent that helps crews schedule jobs. Crews always give a location, but most never mention how far ahead to look, and he doesn't want Claude to have to supply that number on every call.

In the TypeScript Claude Agent SDK, a custom tool defined with `tool()` declares its arguments as Zod fields. Adding `.optional()` to a field lets Claude omit that parameter. He writes the field in the schema like this:

```typescript
hours: z
  .number()
  .int()
  .min(1)
  .max(24)
  .optional()
  .describe("How many hours of forecast to return")
```

The fallback value belongs in the handler, the async function that runs when Claude calls the tool:

```typescript
const hours = args.hours ?? 12;
```

When Claude sends `hours`, the handler uses that whole number from 1 to 24. When Claude omits it, the handler uses 12.